Forty messages into planning a wedding, the couple have settled the venue, date and caterer. The developer of the planning assistant wants those decisions boiled down to a paragraph, so the long back-and-forth stops riding along.

The assistant runs on message threads, a Claude Messages API beta that stores the conversation on the server. A thread is append-only and doesn't support compaction, so its earlier turns can't be swapped for a summary. The way to compact is to start a new thread. The app writes the summary in its own code and sends it as an ordinary message in a create request, including `system` and `tools` again and the `message-threads-2026-08-12` beta header. The relevant fields:

```json
{
  "messages": [{"role": "user", "content": "Summary so far: venue, date and caterer are settled. Next: flowers."}],
  "thread": {"type": "create"}
}
```

Later turns continue from the new response's `id`.